# Design note: keeping Claude's tools off external pages in the desktop app

**Goal.** People in the organization keep opening external sites in the Claude desktop app's Browser pane, while Claude can't use its tools to read or act on those pages.

**Choice.** Set the managed setting `browserExternalPageTools` in `managed-settings.json`:

```json
{
  "browserExternalPageTools": "disabled"
}
```

**Effect by surface.**

- *External pages in the Browser pane:* people can open them, and Claude's tools don't work on them.
- *Local dev server previews in the Code tab:* these keep working with Claude's tools.
- *Cowork and chat in the desktop app:* Claude can't use its tools on any page in the built-in browser, and that includes localhost pages.
- *Terminal CLI:* nothing changes, because it ignores the key. The desktop app is what reads it.

**Accepted values.** Besides `"disabled"`, the desktop app recognizes `"disable"`, and both may be written in either letter case. Left unset, the key lets Claude's tools work on external pages. A mistyped value has the same result: anything else leaves the tools on, and a non-empty string that isn't one of the two accepted values also logs a warning.

**Alternative considered.** `disableBrowserExternalNavigation`, also a managed setting, blocks external sites in the Browser pane for people and Claude alike. It goes further than this goal requires, since people would lose those sites as well. An organization that wants external browsing off for everyone should set that key instead of `browserExternalPageTools`.